`netsuite-suiteskills-finance` is the Finance and Accounting skill of NetSuite SuiteSkills, a plugin listed in the Claude marketplace. Its description in the listing names the work it is used for, including Expense Close Assistant, Match Vendor Credits to Bills, Cash and Liquidity, Executive Financial Reporting, Finance Controls Review and Financial Statement Review. It is one of five skills that the plugin includes.